Several connectors that share one OAuth app's client ID can be reviewed together for the **Continue with Claude** dialog box (beta), with a limit of 10 per request. The request begins at **Submit for review** under **Connectors** on the app's **Settings** tab, though the Claude Console might also offer to include connectors in the app's review. Certain changes and data settings can block a request or cancel it. It also fails outright from the wrong workspace, so switch first to the organization's default workspace.